**Updating offline Claude Desktop on Linux with no password prompt**

Administrator rights are required for each update of the offline Linux package of Claude Desktop on third-party (3P). To spare users a password prompt, add your apt repository to every device's sources and let a systemd timer or management agent do a daily run as root. A successful run doesn't prove an update happened, since a repository outage can pass without errors, so track installed versions. A failure in one command must not stop the rest. The run consists of:

```bash
dpkg --configure -a
apt-get update
apt-get install -y --only-upgrade -o DPkg::Lock::Timeout=600 -o APT::Keep-Downloaded-Packages=false claude-desktop
apt-get clean
```